**Q: I'm reading agent definitions through the Anthropic Terraform provider. How can I tell whether an agent's web fetch tool may follow URLs that turned up in earlier search or fetch results?**

Check the `server_tool_results` block in the `anthropic_beta_agents` data source. Its full path is:

```
items.tools.agent_toolset_20260401.configs.web_fetch.url_sources.server_tool_results
```

This read-only block says which of the `web_search` and `web_fetch` tools' results contribute URLs that may be fetched. It has four nested variants: `all`, `except`, `none` and `only`. Two of them, `all` and `none`, carry no attributes of their own. The other two, `except` and `only`, each hold a `tools` list that names specific tools. The block is null when not set, which allows results from both tools. The provider is in public beta, so breaking changes are possible.